**Q: Building a persona app on Claude. Does the character stay consistent by itself, or do I have to do something?**

You have to prompt for it. In role-based applications, where Claude plays a defined part such as a branded company assistant, keeping the character consistent requires deliberate prompting.

Two techniques do the work. The first is setting the role in the system prompt, where you define who Claude is playing and what personality that character has. The second is preparing Claude for possible scenarios by listing common situations in your prompts along with the responses you expect.

These cover different needs. The system prompt gives a foundation for consistent responses, and the scenario list helps Claude handle diverse situations without breaking character. An enterprise chatbot, for instance, can use both at once.